Zero data retention (ZDR) eligibility for Claude API cache diagnostics is qualified, and restrictions apply to Covered Models. Your prompts and Claude's outputs are not stored. The feature, which diagnoses prompt cache misses by comparing consecutive requests, does briefly retain a fingerprint made of cryptographic hashes and token-count estimates so the following request has something to be compared against.